Phase 5 of `earnings-preview-single`, the single-company earnings preview skill in the S&P Global plugin (Anthropic's anthropics/financial-services repository), is limited to collecting data. Its instruction to Claude reads: "Do NOT calculate margins or growth rates yet." During this Financial Data Collection phase only raw data is written, and the calculations are deferred to Phase 6, Verification & Calculations.